**Q: Claude's working directory was inside its worktree the whole time, so why did Claude Code reject its git command with "runs git outside it"?**

The working directory is only one of the things checked. In a session isolated in a worktree, Claude Code also refuses a Bash or Monitor command that points git at the main checkout, or at another worktree inside the main checkout. The message says the command `runs git outside it` and explains the rule:

```text
Refusing to run it — a worktree-isolated session's git commands must stay in its own worktree. Run the equivalent there, without that path.
```

You don't need to do anything. The message instructs Claude to run the equivalent command in its own worktree.